**Is there a Claude Agent SDK demo example that sends customer bug emails on to developers?**

Yes. The email-agent demo in the anthropics/claude-agent-sdk-demos repository defines "actions", which are specific operations a user triggers with one click in the chat interface. Its Actions Specification (v2) includes an example TypeScript action template named "Forward Bug Reports to Engineering". The template's id is `forward_bugs_to_engineering`, its icon is 🐛, and it lives at `agent/custom_scripts/actions/forward-bugs-to-engineering.ts`. It forwards a customer's bug report to the engineering team along with a priority assessment and reproduction steps. The top of its config looks like this:

```typescript
export const config: ActionTemplate = {
  id: "forward_bugs_to_engineering",
  name: "Forward Bug Reports to Engineering",
  description: "Forward customer bug reports to the engineering team with priority assessment and reproduction steps",
  icon: "🐛",
  // parameterSchema follows
};
```